Whether usage counts as Cowork or as Claude Code is decided by the tab a project was created from, Chat for Cowork and Code for Claude Code. Team and Enterprise prices stay the same, but members should expect plan limits to be used up faster than in a single chat. These billing terms apply to the redesigned Claude projects that Anthropic released in beta on November 30, 2026.